**Code review: a chat loop that mixes reasoning into the answer**

A developer submitted this Python SDK loop, which streams Claude Opus 5.6 over the Claude API with summarized thinking, meaning a summary of the model's reasoning sent ahead of its reply.

```python
client = anthropic.Anthropic()
prompt = "Should a 25% discount or a $15 coupon be applied first?"

with client.messages.stream(
    model="claude-opus-5-6",
    max_tokens=16000,
    thinking={"type": "adaptive", "display": "summarized"},
    messages=[{"role": "user", "content": prompt}],
) as stream:
    for event in stream:
        if event.type == "content_block_delta":
            print(event.delta.text, end="", flush=True)
```

**Comment 1: branch on the delta type.** The request is right, but the loop treats every delta as answer text. Summary content comes as a `thinking_delta` and lives in `delta.thinking`. Only a `text_delta` puts its content in `delta.text`.

**Comment 2: label the blocks.** Without a marker, a reader cannot see where the summary stops. Handle `content_block_start` and print `event.content_block.type`, which gives `thinking` and then `text` when Claude thinks. This loop body fixes both points:

```python
    for event in stream:
        if event.type == "content_block_start":
            print(f"\n[{event.content_block.type}]")
        elif event.type == "content_block_delta":
            if event.delta.type == "thinking_delta":
                print(event.delta.thinking, end="", flush=True)
            elif event.delta.type == "text_delta":
                print(event.delta.text, end="", flush=True)
```

**Comment 3: plan for the second turn.** A chat continues past one reply, and the thinking block's signature streams at the very end of that block. Please don't rebuild the message from the printed strings. Use the SDK's helper to produce the final message so that the signature is preserved.